**The connection check and its pass conditions**

The connection check is the first test after a Helm deployment of a Claude Enterprise MCP tunnel. It passes only when all of these hold:

- Every gateway pod has `2/2` in the `READY` column.
- Your route names are listed on the `relay authenticated` lines of the `tunnel-client` log.
- That same log contains no `at capacity` line.

A pass leaves the tunnel domain and the certificate unproven. Confirming those takes a real tool call through a connector.